A junior analyst reports that "the numbers don't match" in TRES Finance, and his manager asks which two numbers he means.

That question decides the report, according to the tres-report-advisor skill in the TRES Finance plugin for Claude Code. If the user interface disagrees with a report, Asset Balances (`RAW_BALANCES`) is the source of truth for current balances. If on-chain figures disagree with the books, the place to look is Ledger Reconciliation, specifically its Historical Token/Fiat Reconciliation tabs. If the current balance differs from the previous one, Balance Trends (`BALANCE_TRENDS`) has the Previous Amount/Fiat columns to check. If cost basis and quantity disagree, Cost Basis Stack Per Wallet shows the individual lots, because the cost basis stack may differ from the current balance.